Passwords get reused and codes sent by SMS can be intercepted, while phishing does not work against a hardware key, according to Anthropic. For people and small organizations that have no security team, the resulting advice is to protect each account with a passkey or a hardware security key wherever the account supports one. Anthropic gives this recommendation in its article "Preparing your security program for AI-accelerated offense."